User Management is a Manage-only admin permission in Claude Enterprise custom roles. A member whose role is set to "Custom" and who has it can invite members, change member roles, remove members, and manage pending invitations. It is the permission required for the Members page in organization settings, and that page has no view-only mode. Like every admin permission, it can't grant or revoke the built-in Owner, Admin, or Primary Owner roles.